**Where do I find the machine-readable reason when the effective spend limits call fails?**

*I'm writing error handling for `GET /v1/organizations/spend_limits/effective` and don't want to parse message text. Is there a stable code somewhere in the body?*

Yes. When the List Effective Spend Limits endpoint of the Claude API returns an error specific to it, the code is the value of `error.details.error_code` in the response body. Read the `error` object, then its `details`, then `error_code`. The endpoint-specific code to match there is `organization_type_not_supported`, which arrives with HTTP status 400. This beta endpoint, which lists each member's effective spend limit and period-to-date spend, can also return the Claude API's general HTTP errors, so your handler should keep a fallback branch for those.